**I came across "Velocity for Shopify" while browsing Claude plugins. I assumed Velocity was some kind of shipping-speed tool for consumer stores. Is that what it is?**

No, Velocity deals with sales reps and their commissions. According to its Claude marketplace listing, Velocity is a Shopify app for B2B (business-to-business) brands that sell through sales reps, and it calculates commission on every order. The intended user is a brand whose customers and companies are assigned to individual reps. The Velocity for Shopify plugin for Claude manages that setup in Velocity for a Shopify store, covering reps, teams, customer ownership and commissions.